Response times of two to three hours fell to seconds at a storage rental company in Chile after it began using Vambe. The company, Aki KB, appears in the Claude Platform case study on Vambe. Its team had worried about losing the personal touch it was known for, and said Vambe gave it the right mix between technology and human service.